**Where `clear_tool_uses_20250919` fits among the ways to shrink tool output**

`clear_tool_uses_20250919`, under the beta `context-management-2025-06-27`, is server-side context editing on the Claude API, and it is the way to clear tool output later in a conversation that relies on preserved thinking (replayed `thinking` blocks that require an unchanged history). It complements a size limit applied before a result is first sent. A client-side prune is allowed only at a declared boundary, and it must be a pure function of the growing history.